**Q: Does flag order matter in mcpdo? Where do `--format` and `@my-server` go?**

Partly. `mcpdo`, the MCP Inspector's experimental connection client, has these global flags: `--format`, `--plain`, `--connection` / `--conn`, `--catalog` / `--config`, and `--stored-auth-only`. Any of them may appear before or after the subcommand, but they must come before any `--` on the command line.

The `@name` shorthand, which picks the named connection a command runs against, is stricter: it has to come before the subcommand. These lines are all valid:

```bash
mcpdo @my-server tools/list --format json
mcpdo --conn my-server tools/list
mcpdo tools/list --conn my-server
```